An integration that starts engagements in Zoom Contact Center needs the OAuth scope `contact_center:write:engagement:admin`; to update them it needs `contact_center:update:engagement:admin`. Retrieving the list of engagements has a dedicated scope, `contact_center:read:list_engagements:admin`. According to the Engagements table in `granular-scopes.md`, a file of the Zoom plugin in anthropics/knowledge-work-plugins, a single engagement, its events and its survey are all read through one further scope, `contact_center:read:engagement:admin`.